**Q: Checking my understanding: the first questions in the product-legal cold-start interview change how the plugin behaves but don't switch capabilities on or off?**

That matches what the skill says. In Anthropic's anthropics/claude-for-legal repository, the product-legal plugin's setup skill, cold-start-interview, begins with Part 0, titled "Who's using this, and what's connected." It consists of two quick questions asked before any product-legal specifics. The first asks who will use the plugin day to day. The second covers which integrations are connected, such as a launch tracker, document storage or Slack. The skill describes their effect in one sentence: "These shape how the plugin works, not what it can do."